# `"ask"` and `"blocked"` on plugin MCP servers

`"ask"` and `"blocked"` are tool permission values that administrators set for a plugin's remote MCP server in Claude Desktop on 3P. They are keyed to the server's name and apply to every plugin's server with that name. Besides `orgPluginSettings` and policy-only entries, a regular `managedMcpServers` entry can set them when it matches a plugin's server by URL or by name.